# Briefing: Cloze MCP in the Claude Marketplace

**What it is.** Cloze MCP is an entry in the Claude Marketplace, found at claude.com/marketplace/plugins/cloze, and it carries the subtitle "Cloze Relationship Management." The entry presents the Cloze MCP Server and includes an "Add to Claude" link.

**What the listing claims.** In the listing's own words, "The Cloze MCP Server lets you securely access your Cloze data and take action." That sentence makes two claims: a user can reach the data kept in Cloze, and a user can also act on it. The listing then names four kinds of work as examples of what can be done through the server:

1. Creating contacts
2. Managing leads
3. Prepping a listing
4. Launching a campaign

**What it provides.** A tool, in this context, is one of the named operations that the server offers. The Cloze MCP Server has 20 of them, which the Marketplace entry gives in alphabetical order:

`about_me`, `add_note`, `add_todo`, `full_content`, `person_add`, `person_change`, `person_count`, `person_find`, `person_find_steps`, `person_tags`, `person_views`, `project_add`, `project_change`, `project_count`, `project_find`, `project_find_steps`, `project_tags`, `project_views`, `save_draft` and `timeline`.

All 20 names are written in lowercase. Nineteen of them join their words with underscores, and `timeline` is the only name made of a single word.